Two engineers at an online tutoring company disagree about an error. Saving their Claude workspace with an Amazon S3 bucket selected failed on exactly one check, starting "Another organization's External Storage". One wants to build a new bucket, and the other wants to ask Anthropic.

Either could be right. In Enterprise Frontier Safeguards (EFS, in beta), customer-owned storage has two workspace settings, and the one that carries the error determines the action:

| Error appears under | Action |
| --- | --- |
| **Safety Case and Transcript storage** | Contact the Anthropic account team. |
| **Sealed Safety Data storage** | Choose a new bucket name with its own key and roles, and start again with **Connect storage**. |

They look at the Claude Console again and see the error under **Sealed Safety Data storage**, so they begin **Connect storage** with a new name. This split applies only when that check is the sole failure.